**Q: A colleague told me Doppel's threat reports used to take a few days and now get done in hours thanks to AI agents. Is she right?**

She is. Anthropic's case study on Doppel, the phishing and social engineering defense platform, says a threat intelligence report that took two to four days by hand now takes hours. The reason is that AI agents handle the evidence gathering and synthesis. Those agents include ones built on Claude, though the case study does not say that all of them are. Doppel's analysts write these reports for customers as part of the judgment-heavy work they took on once alert triage was automated.